**Direct billing as a precondition for app owners**

Check how your organization pays for Claude before building on the linked billing beta. If Anthropic isn't the one billing it directly, Anthropic can't charge linked customers for you, so use an organization that does pay Anthropic directly. Attempts from the wrong kind of organization show up in the Claude API as a `403 permission_error` with no error code.